A Claude Console user who wants an organization deleted first needs to check which role they hold, since the request is restricted to a single role. Someone without Admin status in that Console organization has no ability to request deletion. The role that does carry this ability is Console Admin, so the request has to come from one of the organization's Admins.